**Q: I've just joined a recruiting team that runs on Greenhouse, and a colleague told me the Claude connector is only good for looking up candidate profiles. Is that all it does?**

No, it does more than that in two ways. First, the Greenhouse connector for Claude covers more record types than candidates. Its marketplace listing names candidates, applications, jobs, interviews, scorecards, offers and more. Second, it is not limited to lookups: the listing says you can search, analyze and update those records. You make the requests in plain language, for example by asking Claude to summarize the scorecards from a candidate's final round or to create an opening for a new role.